**Why an archived tunnel certificate is missing from the list**

When an archived certificate does not show up in the response of `GET /v1/organizations/tunnels/{tunnel_id}/certificates`, the cause is the default filter. This deprecated Admin API beta endpoint, List Tunnel Certificates (superseded by `/v1/tunnels` on the Claude API), excludes an MCP tunnel's archived certificates unless the caller asks for them. The way to ask is an optional boolean in the query string, which is `false` when omitted and is named `include_archived`.

```
?include_archived=true
```